**I'm new to connectors and was told each one exposes "tools." For pulling information out of Salesflare into Claude, is it mostly a set of list tools?**

That's correct. Tools are the named operations a connector makes available to Claude, and the Salesflare connector has seven that list data from the Salesflare CRM: `list_accounts`, `list_contacts`, `list_opportunities`, `list_pipelines`, `list_tags`, `list_tasks` and `list_users`. One more retrieval tool has a different naming pattern, `get_account_feed`. The connector's remaining tools create or update accounts, contacts, opportunities and tasks. Reading, like writing, happens according to the permissions of the connected Salesflare user.